The cost limit per task is required in a measured search on a Claude API workload because the plan includes paid levers, latency changes that add cost. It is a different thing from the budget for measuring. Unless the user named a limit or said speed at any price, paid levers are priced and described as "not tried: above your cost limit" and are not measured. The exception is a pairing that could stay within the limit.